An HTTP 409 received while updating a Claude Tag Bundle's GitHub repository lists has one endpoint-specific code, `slack_channel_set_up_settings_conflict`. An HTTP 400 may carry a repository-specific code, or else `cmek_operation_unsupported`, `cmek_not_ruled_out`, `bundle_on_call` or `bundle_attachment_not_supported`. A client finds these values under `error.details.error_code` when it calls the Claude API's beta Update Bundle Repositories endpoint at `POST /v1/organizations/claude_tag/bundles/{bundle_id}/repositories`.